**Recognition drill: which SDK wrote this line?**

The Claude Admin API manages an Anthropic organization (members, invites, workspaces, API keys) and appears in every SDK released from August 26, 2026 on, under the beta organization namespace. Each line below lists members with a limit of 10. The language can be identified from spelling alone.

```text
A  client.beta.organization.users.list(limit=10)
B  client.beta.organization.users.list(limit: 10)
C  client.beta.organization.users.list({ limit: 10 })
D  client.beta().organization().users().list(UserListParams.builder().limit(10).build())
E  client.beta().organization().users().list(UserListParams::new().limit(10))
F  client.Beta.Organization.Users.List(new() { Limit = 10 })
G  client.Beta.Organization.Users.ListAutoPaging(ctx, params)
```

**A and B** share one accessor chain and differ in a single punctuation mark. A is Python, whose returned iterator fetches later pages unprompted. B is Ruby, where `.auto_paging_each` covers all pages and `.data` holds only one.

**C** wraps the argument in an object literal, which marks TypeScript. A `for await` loop over the call auto-pages. Multi-word sub-resources in TypeScript are camelCase: `apiKeys`, `rateLimits`, `serviceAccounts` and `externalKeys` (the external keys used for customer-managed encryption keys, CMEK).

**D and E** put parentheses after each step, because Java and Rust reach the resources through method calls. The builder ending in `.build()` gives D away as Java, and its pager is `.autoPager()`. The `::new()` constructor makes E Rust, with the snake_case `.auto_pager()`.

**F and G** capitalize every segment of the path. F is C#, which continues with `await foreach (var u in page.Paginate())` on the page that `List` returned. G takes a `ctx` argument, so it is Go; paging is requested in the method name, and the result is consumed with `.Next()` and `.Current()`.